**Overriding config for a single browser action**

Config overrides for browser toolset members are defined action by action in the Claude Messages API, with a separate object type for each. Overrides for the `wait` action, which pauses for a duration, use `BrowserWaitConfig`. Those for `type`, which enters a literal string at the current focus, use `BrowserTypeConfig`. For `triple_click`, the triple left-click action, the matching object is `BrowserTripleClickConfig`.